While a fix for a Sentry error sits in review, the broken code path could be switched off with a LaunchDarkly flag. The Sentry autofix quickstart describes how to add this: the agent only requests the change through an extra custom tool, handled on the host server just as `open_pull_request` is. Config pins the flag key, and no call goes to LaunchDarkly until a person approves it, for example with a CLI prompt or a Slack button. The CLAUDE.md in anthropics/claude-quickstarts titles this extension "A feature flag instead of a wait".